Conversations survive a killed and restarted server when the app never held them in the first place. In the assistant-ui quickstart from Anthropic's claude-quickstarts repository, they live in Claude Managed Agents sessions, and a past chat is reconstructed on demand, including its tool calls, its approvals and denials, and its chart. The reconstruction feeds the session's stored event log through the app's reducer, and the log itself comes from `sessions.events.list()`.